What can Claude touch through the IronFlock plugin?

The IronFlock plugin in the Claude marketplace covers five kinds of IronFlock material: devices, apps, alarms, logs and project data. Once the plugin has connected Claude to IronFlock in the cloud, which happens through browser sign-in, you can work with any of those from Claude. A request about an alarm falls inside that scope, and so does one about log output, a particular device, an app, or the data belonging to a project. The marketplace listing sums it up as "Work with devices, apps, alarms, logs and project data."